Three settings fail, each on its own, to meet the minimum for matching JWTs (JSON Web Tokens) in a Claude API federation rule. One is `audience` by itself. Another is a `subject_prefix` made only of a wildcard, like `*`. The third is an `iss` entry in `claims` equal to the issuer's own `issuer_url`, since such an entry narrows nothing. What the rule needs is at least one of a non-wildcard-only `subject_prefix`, `claims` or `condition`, set in its `BetaFederationRuleMatch` object.